Three MCP servers for tracking project work come included with the Engineering plugin in anthropics/knowledge-work-plugins: one for Linear, one for Asana and one for Atlassian, which covers Jira/Confluence. Teams on Shortcut or ClickUp will see those two products listed as other options. Because the plugin's files describe tools by category, all five are grouped under Project tracker and referred to with the placeholder `~~project tracker`.